The head of training at a regional bank has three groups to onboard: general staff who write and research, operators who run multi-step processes, and a technical team. He needs to know which tool to show each group.

Anthropic's guide "Claude for the financial industry" sorts Claude into three pillars by audience. Pillar 01, Chat, is for every knowledge worker and covers policy and memo drafting, research synthesis, and email and client communications. Pillar 02, Cowork, is for business operators and analysts; Claude does multi-step work across their existing tools with humans in the loop, such as deal room prep, KYC and onboarding, and portfolio and ops reviews. Pillar 03, Code, serves engineers and quants with legacy COBOL and Java migration, quant notebooks and models, and test and review automation.

His three sessions map onto those pillars in that order.